Take an evaluation run with 3 million input tokens and 1 million output tokens, submitted through Claude's Message Batches API. At $1 per million input tokens and $5 per million output tokens it costs $8, and at $2 and $10 it costs $16. The $8 figure corresponds to Claude Sonnet 5, Claude Sonnet 5.5 or Claude Sonnet 5.6, which share the lower rate. The $16 figure corresponds to Claude Opus 5.5 or Claude Opus 5.6.